`claude_apps` is where code reads a chat and session tag's value in a report from Claude Platform's Usage and Cost Analytics API (beta header `analytics-usage-cost-2026-08-24`). The read must use the tag key as it's stored. When every row comes back without a value, verify that spelling, confirm that the request groups by `tags.claude_apps[<key>]`, and check that the tag is allowed on chats and sessions.